Publishing is the step that sends a Sign in with Claude OAuth app (beta) to Anthropic for review so that any Claude user can sign in. It comes after you test sign-in with the app's test users. The standard process doesn't apply unchanged to every app. Publishing works differently when the app offers Linked billing, when only your organization's members sign in, when your organization has invoiced billing, or when your default workspace is in the EU.